**The place a person connects from changes what they see**

Two people can add the same Claude connector and have different experiences. One working in the iOS or Android app for Claude gets no sign-up offer. Another who installs a plugin (a bundle of connectors and tools) that packages your connector with others gets none at that moment, though it may appear afterward, during the plugin's setup. In both situations the absent element is the **Continue with Claude** dialog box from the beta feature sign-up from your connector.